# Questions and answers: AI Fluency and evals for Claude users

**What does AI Fluency mean?**
It means being able to collaborate effectively with AI tools. Knowing which buttons to click is only part of it; the term also covers the judgment needed to use AI well in different situations.

**What are the four Ds?**
Delegation, Description, Discernment and Diligence. They are the core competencies of the 4D Framework for AI Fluency, and in combination they help you make the most of your interactions with AI.

**Who developed the 4D Framework?**
It came from a research collaboration between two professors: Joseph Feller at University College Cork and Rick Dakan at Ringling College of Art and Design.

**Where can I study the competencies in depth?**
A free AI Fluency course covers all four, using practical exercises and real-world applications.

**How do I find out whether Claude is good at one of my tasks?**
Run evals, short for evaluations. These are systematic tests of how well Claude handles the specific kinds of tasks you care about, and they develop your intuition for assessing its outputs. Discernment, the competency of critically evaluating AI output, is essential here.

**Why test on my own tasks?**
Your work is unique. Claude might excel at drafting marketing copy yet need more guidance for technical documentation in your domain.

**What will simple evals tell me?**
They show where Claude contributes most to your workflow and which tasks call for extra context or examples. They also build your confidence in its outputs for work that recurs.